**"No files found in response" with Claude Skills**

"No files found in response" is what the October 2025 Claude Cookbook Skills notebook (Python, Skills beta) prints when a Claude API response yields no file IDs to download. Four checks are recommended:

1. The code execution tool, `{"type": "code_execution_20250825", "name": "code_execution"}`, is included in the request.
2. The response content shows that the skill was loaded.
3. The task actually requires creating a file.
4. The response text has been read for error messages.